Postiz, the social media automation plugin for Claude Code made by Nevo David, works with 28+ platforms. Its listing in the claude.com plugin marketplace names seven of them: X, LinkedIn, Reddit, YouTube, TikTok, Instagram and Facebook. The listing follows those names with "and more", so the seven are a sample of the supported platforms and not the complete set.